Agents with many tools face two different needs on the Claude API. When the catalog is large, Claude can find and load tools on demand using the tool search tool. When a workflow uses several tools and latency or token usage is the concern, Claude can invoke them from inside code execution, known as programmatic tool calling. Both began as betas on November 24, 2025 and dropped the beta header on February 17, 2026.